**The `caller` field of a `tool_use` block**

`caller` is a field on `tool_use` blocks in Programmatic Tool Calling (PTC), the Claude API feature (beta messages API) that lets Claude's code invoke tools. It shows where a tool call came from. A type of `direct` means the model invoked the tool itself, while `code_execution_20250825`, the value in the Claude Cookbook tutorial of November 24, 2025, means programmatic invocation from the code execution environment. In Python, with `block` as a `tool_use` block:

```python
tool_name = block.name
caller_type = block.caller["type"]
if caller_type == "code_execution_20250825":
    print(f"[PTC] Tool called from code execution environment: {tool_name}")
elif caller_type == "direct":
    print(f"[Direct] Tool called by model: {tool_name}")
```